Thinking blocks on Claude models that run the preserved-thinking check are bound to the conversation that generated them. Editing `system`, `tools` or an earlier message invalidates that reasoning, and those same edits restart the prompt cache. One discipline protects both: leave `system` and `tools` fixed for the session and treat `messages` as append-only. The check ignores `cache_control` markers, `effort`, `max_tokens` and `tool_choice`.